A weather analytics company wants its agents' sandboxes to call an outside forecast API through a proxy that supplies the API key. The developer has flipped the switch for this and wonders what else to fill in. On a self-hosted Claude Managed Agents server, that proxy is the egress gateway, and enabling it makes three settings required.

`egress.gateway_key_file` is the path of a file with the key that the gateway presents to the server. `egress.ca_cert_file` is the path of the PEM certificate of the gateway's certificate authority. `egress.gateway_proxy_address` is the `host:port` where sandboxes reach the gateway's proxy port.

```yaml
egress:
  gateway_enabled: true
  gateway_key_file: /etc/cma/gateway.key
  ca_cert_file: /etc/cma/gateway-ca.pem
  gateway_proxy_address: gateway.example.com:8080
```

The paths and address here are placeholders. None of the three has a default, and setting any of them without `gateway_enabled: true` stops the server from starting.